The Branch B fallback in the `tres-invoice-bill-matching` skill (TRES Finance plugin for Claude Code) searches for the transaction that paid a known invoice or bill. It runs when an invoice has zero suggestions, and always for bills. Claude first asks the user for an approximate date of payment and reminds them, "if you have the tx hash, that's fastest". If the user can't be specific, the default window is `[dateCreated, dateCreated + 60 days]`. The skill holds that payments happen on or after the bill/invoice date, usually within days.